Rolling a plugin back or promoting a version in a Claude Enterprise organization means changing which version members are served, and the Plugins API call for that is `POST /v1/organizations/plugins/{plugin_id}`. Removing the plugin takes `DELETE /v1/organizations/plugins/{plugin_id}`, and fetching its details takes `GET` on that same path. Adding a brand-new plugin is done with `POST /v1/organizations/plugins`, while seeing the inventory is done with `GET /v1/organizations/plugins`.